SuperMe, a plugin in the Claude marketplace, describes in its listing what a user gets after asking for advice, ideas or feedback. The user is said to see constructive pushback, key context and relevant trade-offs, debated in real time by the actual people who have done the work. The listing contrasts this with receiving just a single, summarized chat response.